Developers who want a starting point for a picker, a confirm dialog, a progress view or a display widget in an MCP app do not have to write the HTML from nothing. Reusable scaffolds for those four widget types come with the `build-mcp-app` skill in the `mcp-server-dev` plugin (anthropics/claude-plugins-official), in the file `references/widget-templates.md`.